One column in a crossword-construction helper's log is labeled "cache OK", and the developer wants to fill it from a single value. The Claude API offers two values that answer different questions. Cache diagnostics, the feature that compares a request with the previous one, looks at request structure, independent of whether the cache actually hit. `usage.cache_read_input_tokens` shows how many tokens were read from the prompt cache, without saying what changed when it falls to zero. The log needs both columns:

```python
def log_turn(response):
    print("cache reads:", response.usage.cache_read_input_tokens)
    print("diagnostics:", response.diagnostics)
```

Here `response` comes from `client.beta.messages.create(...)` in the Anthropic Python SDK, called with a `diagnostics` argument that names the previous response's `id`. A report of no divergence does not by itself establish a cache hit. The feature is stable on the Claude API and Claude Models on Google Cloud (Anthropic managed), for supported models such as `claude-opus-4-8`.